Users of Emeka's translation workbench sometimes see a blank alert box when Claude tries to edit a file and the attempt fails. His interface prints the failure's description, and on some failures no description exists. In the beta Claude Messages API, a failed `text_editor_code_execution` server tool call appears as a `text_editor_code_execution_tool_result_error` inside a `text_editor_code_execution_tool_result` block. The `error_message` field is optional and may be null, which explains the empty box. The `error_code` field is required and is one of `invalid_tool_input`, `unavailable`, `too_many_requests`, `execution_time_exceeded` or `file_not_found`.

```json
{
  "type": "text_editor_code_execution_tool_result_error",
  "error_code": "file_not_found",
  "error_message": null
}
```

Emeka can write his own alert text for each of the five codes and add `error_message` beneath it only when a value is present.